# A spend alert that fires too early

An alert on Claude API token spend can trigger before real usage reaches its threshold if it adds the token counts from all OpenTelemetry spans in a trace. A Messages API request produces multiple spans, for example a client span from the Anthropic SDK and a server span from the API with child spans beneath it. The same tokens are recorded on several of a request's spans, so an unfiltered sum overcounts. The cause is repeated token usage.